Under the example ONCALL.md policy in Anthropic's oncall-kit, written for a fictional web shop, an incident exists when a human declares one. The declaration is a thread in `#checkout-oncall` beginning `🔴 INC:`, a format that matches the `incidents` binding in STACK.md, the file produced by the kit's Discover phase. Claude may propose that something deserves an incident, but it never declares one.